**Must access keys be passed when creating a Bedrock client for Claude?**

No. In Python you can leave out `aws_access_key` and `aws_secret_key`, and in TypeScript you can leave out `awsAccessKey` and `awsSecretKey`, as long as AWS credentials exist elsewhere. For example, export them before running the program:

```bash
export AWS_ACCESS_KEY_ID="<access key>"
export AWS_SECRET_ACCESS_KEY="<secret key>"
```

Keys stored in `~/.aws/credentials` work too. Both languages' `AnthropicBedrock` client, which calls Claude on Amazon Bedrock, can authenticate through these sources, known as the default AWS credential providers.